`Sessions.Delete`, reached as `client.Beta.Sessions.Delete` in the Anthropic Go SDK, removes a session in Claude Managed Agents (beta). A session is the object that `client.Beta.Sessions.New` creates from an agent and an environment. The delete method accepts a context, the session's ID and an empty `anthropic.BetaSessionDeleteParams{}`. It returns two values; the example discards the first and inspects the error.

```go
_, err := client.Beta.Sessions.Delete(ctx, session.ID, anthropic.BetaSessionDeleteParams{})
if err != nil {
    panic(err)
}
```